A fleet may mix machines that reach Anthropic's models through claude.ai with machines that send requests to the organization's inference provider. One Claude Desktop configuration template can describe the settings for both groups, provided both checkboxes stay selected at export. The claude.ai devices correspond to **Standard Claude Desktop** and the others to **Third-party inference**; the two choices sit under **Settings to include** in the window opened by Developer → Export Configuration Template….